The plugin that Andrea's startup built for its scheduling product is done. It validates, and the files sit in a public GitHub repository. Andrea has been asked to get it in front of users and is looking for where to send it.

Submissions to Anthropic's directory go through the developer portal at claude.ai/directory/manage. A plugin, meaning a folder that packages skills, MCP connectors, commands, and agents, is ready for this step once it validates and is pushed to a public GitHub repository. In the portal, Andrea selects **Submit new**, chooses **Plugin bundle**, and fills in the fields.

Plan and role requirements govern who can submit to the directory, so she should confirm that she meets them. After she submits, a scan checks the plugin's files again and runs a security scan before the plugin is listed.